**The `organization:manage` permission and Inference hooks**

`organization:manage` is the claude.ai permission needed to configure Inference hooks, the feature that holds prompts and tool calls for an allow or deny verdict from an organization's AI security server. Two roles carry it: **Owner** and **Primary owner**. The **Admin** role does not. The permission is one of two access conditions, because Inference hooks are offered only to Claude Enterprise organizations.